**Q: The `next_page` value I get when listing role permissions in the Claude API looks like base64. Can I decode it and build my own tokens to skip ahead?**

Don't. On the List Compliance Role Permissions endpoint (`GET /v1/compliance/organizations/{org_uuid}/roles/{role_id}/permissions`), the pagination token is opaque. Clients should not parse it or interpret its contents, because the format may change without notice, and code that depends on today's format could break.

The supported use is to copy the string from a previous response's `next_page` field and send it as the optional `page` query parameter, which returns the next page of results:

```
GET /v1/compliance/organizations/{org_uuid}/roles/{role_id}/permissions?page=$NEXT_PAGE
```

Here `$NEXT_PAGE` stands for the token exactly as the previous response returned it.